**If I leave `groups` as `{}` in the Telegram plugin's access.json, the bot only works in DMs. Correct?**

Correct. In the Telegram plugin for Claude Code, `groups` is an object naming the groups where the bot is active, so an empty object makes the bot DM-only. Groups are off by default, and you opt each one in. Every entry is keyed by the supergroup ID, a negative number starting with `-100`, and holds two fields, `requireMention` and `allowFrom`:

```jsonc
"groups": {
  "-1001654782309": {
    "requireMention": true,
    "allowFrom": []
  }
}
```

Rather than editing `~/.claude/channels/telegram/access.json` by hand, you can run `/telegram:access group add -1001654782309` to enable a group and `/telegram:access group rm -1001654782309` to disable it.